**What goes in `_meta` to get my MCP App on Claude's Artifacts page?**

*Remote connector, app renders already. What's the exact change?*

Mark one tool as a global entry point by editing its `_meta` on your server. Add the key `openai/ui`, give it an object whose `entrypoints` list includes a `global` entry, and leave `ui.resourceUri` in place. In your `tools/list` result, the marked tool looks like this:

```json
{
  "name": "open_studio",
  "title": "Example Studio",
  "description": "Open Example Studio.",
  "inputSchema": { "type": "object" },
  "_meta": {
    "ui": { "resourceUri": "ui://example/home" },
    "openai/ui": { "entrypoints": [{ "type": "global" }] }
  }
}
```

Claude can then list the app, provided the connector is Verified or custom, the organization has access, and the user has the unified Claude experience.